The head of a small design studio wonders whether bringing in AI means tearing up how her team already works and starting over. Eric Pelz, Head of Technology for AI at Asana, argued against that in Anthropic's customer story on Asana, whose AI features use Claude. His view was that AI belongs inside current processes: "The most effective way to adopt AI across your team is in the context of your existing work and processes. Rather than redefining how you work from first principles, you can build on top of how you already collaborate, utilizing AI to remove bottlenecks, add helpful insights, or even preemptively escalate to get support." On his advice, the studio would keep its collaboration habits and add AI where work stalls.